Video Creation Skills, a plugin that has Claude make branded, narrated videos, starts by building the user's brand kit. Making videos comes after that step. The plugin's listing in the Claude marketplace states the order in the words "Builds your brand kit first", and names it ahead of voicing, quality review and MP4 export.